**Q: Where's the refusal category in a server-side fallback response from the Claude API? And why would I care?**

Find the `fallback` block that comes after the declined attempt and read its `trigger.category`. That value is the category of the decline.

It matters for cost. Server-side fallback, a beta feature enabled with the `server-side-fallback-2026-07-01` header, retries a refused request on another model, and it treats early declines conditionally: an attempt that declined before writing any output is billed only when its category is one of the billed categories. The token counts can't settle the question, because a declined attempt reports its tokens whether or not it's billed. An attempt that declined partway through its output is a different case and is billed regardless.